# Reading the group paths in the Claude Compliance API

The Claude Compliance API has three operations for reading groups, and their paths build on one another. All three use the HTTP method GET, so the path alone tells them apart.

```
GET /v1/compliance/groups
GET /v1/compliance/groups/{group_id}
GET /v1/compliance/groups/{group_id}/members
```

The shortest path belongs to List Compliance Groups. It ends at the word `groups` and carries no identifier, because it addresses groups as a collection rather than any single one.

Adding one segment produces Get Compliance Group. The braces in `{group_id}` mark a path parameter, a placeholder that the caller replaces with the identifier of a particular group. A request to this path retrieves that one group.

A further segment, `members`, produces List Compliance Group Members. The group is still identified by `group_id` in the path, but the subject of the request shifts from the group itself to its members, which the endpoint lists.

Two patterns hold across the set. Every path begins with the prefix `/v1/compliance/groups`, and the identifier, wherever it appears, comes directly after that prefix. The names also follow the paths: the two operations that begin with "List" end in a plural word (`groups` or `members`), while the one that begins with "Get" ends in the identifier of a single group.